**Q: I've streamed plain text from the Claude API for a while. With tool calls, the chunks look like broken JSON and the stream sometimes pauses. Is my connection flaky?**

Both effects match how tool use streaming is described in the evaluation of the Claude Cookbook's Retrieval Augmented Generation (RAG) guide, published July 2, 2024 for Claude 3-era documentation.

A delta is a streaming event that updates a content block. Text deltas carry simple text updates. `tool_use` deltas carry partial JSON strings for the `input` field, so a single chunk can look incomplete.

The pauses have their own explanation. There may be delays between streaming events for `tool_use` deltas because the model emits one complete key-value pair at a time. A gap during a tool call can therefore be ordinary streaming behavior.